**Comparison: two skills that keep keyword numbers from being mixed**

Automations.app's Keyword Research Skills plugin for Claude is described in its marketplace listing as a set of 12 read-only skills for keyword research in search engine optimization (SEO) and pay-per-click advertising (PPC). The listed uses run from discovering keywords, analyzing search intent and search engine results pages (SERPs), clustering topics and finding content gaps to assessing difficulty, prioritizing and reviewing negatives. Two of the skills share a concern with figures that should not be blended, and they differ in scope.

| | `keyword-difficulty` | `keyword-metrics-methodology` |
|---|---|---|
| Task | Evaluates ranking feasibility | Reconciles keyword metrics |
| Works with | Vendor keyword difficulty and local SERP evidence | Keyword volume, CPC (cost per click), difficulty, first-party performance and forecast methodology |
| Avoids mixing | Provider scales | Incompatible definitions |

The `keyword-difficulty` skill addresses how feasible it is to rank. It relies on both of its inputs, the vendor's difficulty figure and local SERP evidence, and the listing recommends it for comparing attainable topics without mixing the scales of different providers.

The `keyword-metrics-methodology` skill covers more measures. Difficulty is only one of the five things it reconciles, next to volume, CPC, first-party performance and forecast methodology, and it does so while keeping incompatible definitions apart.